The "Export Data" button starts a Claude organization data export. A Primary Owner on a Team or Enterprise plan finds the export under Organization settings > Data and privacy, in either the Claude web app or Claude Desktop. Clicking the button begins processing, and there may be a small delay while the export is generated. When it is ready, a download link arrives by email at the address associated with the Primary Owner's account.